**How to prepare for a fix after MCP tunnel setup in Claude Enterprise**

The setup component of an MCP tunnel stack, called `setup`, stores values for the tunnel. A mistake at that stage is fixable, and the steps below sort out which fix applies and what the network must permit.

1. **Name the problem.** Three remedies are worth telling apart. A domain or ID that `setup` stored incorrectly can be corrected afterward. Setup can be run again, which counts as a setup repair. A certificate authority (CA) that is unused can be revoked, which is also a setup repair.

2. **Confirm a bad value before you change it.** Compare the domain and ID that you intended with the ones that were stored, and note which of them differs. That value is the one to correct.

3. **Check egress before another setup run.** Every run with a setup token connects to `api.anthropic.com` on 443 TCP, and this includes a later CA replacement. No inbound firewall rule is needed.

4. **Check the Claude IP allowlist, if your organization has one.** It applies to setup tokens, and Anthropic checks the address when setup runs. An Owner or Primary Owner adds the egress address of the cluster, host, or forward proxy. A missing address makes setup fail with 403.

5. **Check the forward proxy, if it intercepts TLS.** It must pass the `anthropic-beta` header unchanged in the setup component's requests to `api.anthropic.com`, and it must keep the `Authorization` header out of its logs.

6. **Confirm that a CA is unused before you revoke it.** The revocation repair is meant for a CA that is not in use.